A property-management app has an agent that files repair tickets in an outside ticketing system, and the agent needs that system's access token. The developer wants to pass the token in through a Terraform variable and asks how to declare it properly.

With the Anthropic Terraform provider (beta), the token belongs in an `anthropic_beta_vault_credential` resource. That resource's secret arguments, among them `token_wo` and `secret_value_wo`, are write-only: Terraform sends them to the API without recording them in state or plans. Any variable that feeds one of these arguments should be declared with `ephemeral = true`:

```hcl
variable "ticketing_token" {
  ephemeral = true
}
```

The developer then supplies that variable to the credential's `token_wo` argument. Each write-only argument has a companion ending in `_wo_version`, here `token_wo_version`, which the developer changes later whenever a new token must be sent.